The Files API on Claude Platform serves both ends of a code execution job. On the way in, it supplies the code execution tool with inputs, for example datasets and documents uploaded beforehand and identified by `file_id`. On the way out, it lets the developer download what the tool produced, for example charts. This pairing is where the Files API is particularly useful.